An engineer at an online furniture shop wrote instructions telling Claude to file a bug ticket whenever an order sync fails. The instructions live in an Agent Skill, a folder whose `SKILL.md` file Claude reads when the task becomes relevant. They say "use create_issue," and runs keep ending in a "tool not found" error.

The ticketing tool comes from an MCP (Model Context Protocol) server, and Skills that use MCP tools should always name them in fully qualified form. The format is `ServerName:tool_name`: the server's name, a colon, then the tool's name within that server. With a server called `GitHub`, the corrected line in `SKILL.md` reads:

```markdown
Use the GitHub:create_issue tool to create issues.
```

She applies the same format to every other MCP tool that the Skill mentions.